**Is there a way to avoid making people sign in twice, once for Claude Desktop's bootstrap config and again for inference?**

The device-code mode can do that. It applies when your bootstrap server (the endpoint you host that returns each user's Claude Desktop configuration), or the gateway it fronts, acts as the authorization server itself. It must implement RFC 8414 discovery and the RFC 8628 device-code grant.

On the MDM side you set only `bootstrapUrl`, without `bootstrapOidc`. One sign-in then covers both the configuration fetch and inference, provided they share an origin. Concretely, the app reuses the bearer token for inference when `inferenceGatewayBaseUrl` has the same origin as `bootstrapUrl` and `inferenceCredentialKind` is `interactive`.